**The MCP SDK readiness summary**

The readiness summary is a public record that Model Context Protocol (MCP) release managers maintain under SEP-3398, a process proposal accepted 2026-10-14. It lists SDK versions, conformance results, gaps, owners, and expected resolution dates for an upcoming specification release. SDK maintainers have a reporting duty in the same process: they provide their conformance results and outstanding blockers to the release managers who coordinate the cycle.